**My handler switches on `error.details.error_code`, but activating our EFS bucket returned a 400 without one. Is the response broken?**

It isn't. When you activate External Storage (Anthropic's record of your Amazon S3 bucket) through the Admin API, Anthropic may refuse the bucket's AWS account ID, its name, or its region. Such a refusal comes back as a 400 error that has no `error.details.error_code`.

The instructions are in the error's `message`, so read that field to learn what to do. If you script customer-owned storage setup for Enterprise Frontier Safeguards (EFS, in beta), let the handler accept a missing code on the activate call, and have it print the `message`.